**A research assistant for a newsroom**

An editor asked Felix for an assistant that shows where its statements come from, works through hard questions before answering, and looks things up online. His prototype runs on version 0.35.0 of the Anthropic TypeScript SDK and relies on prompt wording and a scraper that he wrote himself.

Each request corresponds to a feature added in early 2025:

| Need | Feature | Version | Date |
|---|---|---|---|
| Showing sources | citations | 0.36.0 | 2025-01-23 |
| Working through a question | claude-3.7 with support for thinking | 0.37.0 | 2025-02-24 |
| Looking things up online | web search capabilities for the Claude API | 0.41.0 | 2025-05-07 |

Felix's version predates all three. Web search was the latest addition, so moving to 0.41.0 or later puts his project past every one of these releases.